Opening a fresh terminal tab for Docker commands is second nature to the developer of a sourdough-baking coach, and it matters once she wants a test login for the console of her self-hosted Claude Managed Agents Compose stack. The console needs single sign-on, and the release's mock sign-in provider supplies it for a trial.

She first confirms that nothing on her machine is using port 8080. Then, in the terminal reserved for `docker compose`, she restarts the stack with the additional Compose file:

```bash
export COMPOSE_FILE=docker-compose.yml:docker-compose.oidc.yml
docker compose up --build -d
```

The `export` applies to that terminal alone, so every new tab she opens for `docker compose` needs the line again.

Only throwaway data belongs in this setup. The mock provider hands an administrator's token to whoever reaches it, including sandbox containers on Docker Desktop and, under some Docker Engine releases before 28.3.3, machines on her network.